**Questions about platform differences in Anthropic Sandbox Runtime**

*What does Anthropic Sandbox Runtime (`srt`) use on each operating system?*
On macOS it runs `sandbox-exec` with custom profiles and needs nothing else installed. On Linux it uses `bubblewrap` (bwrap) for containerization. Windows support is alpha and depends on a bundled helper, `srt-win.exe`, with no additional dependencies.

*Can `srt` restrict the network and leave the rest mostly open?*
On macOS it can. The top-level `"default": "allow"` is macOS only and needs `network.default` set to `"deny"`. Chosen paths can still be protected from writes:

```json
{
  "default": "allow",
  "network": {
    "default": "deny",
    "allowedDomains": ["github.com"],
    "deniedDomains": []
  },
  "filesystem": { "denyRead": [], "allowWrite": [], "denyWrite": ["~/.aws"] }
}
```

A command under this configuration can still write a file, a shell startup file for instance, that later runs outside the sandbox.

*Does the workspace-only recipe change between macOS and Linux?*
The home directory path does. The recipe puts `/Users` in `denyRead`, or `/home` on Linux, and sets both `allowRead` and `allowWrite` to `["."]`. Reads under the denied tree fail except in the current working directory, while `/usr`, `/lib` and other system paths remain readable.

*How is a write deny enforced on Linux?*
Each one is a read-only bind mount, effective only in the mount namespace in which it was made. A process needs no capability to create a user namespace, and doing so gives it full capabilities over a private copy of the mount tree, where it could remove the binds. For that reason `srt` does not let a sandboxed command create a user namespace by default.